A developer looking for a `thinking` field on a Claude Managed Agents agent won't find one, because thinking is permanently on in that product. The available adjustment is effort, a setting on the agent's model that raises or lowers how much Claude reasons. When thinking takes place, the session signals it with a session event that carries no text, named `agent.thinking`.